Dana teaches high school biology and has just posted a keyboard-typed note on a Claude Slides deck. She wants to get back to her conversation and close the deck, and she isn't sure how many times to press Escape.

After a comment is posted on a Claude Slides deck or a Claude Design design, the first Escape closes the comment box. The second Escape leaves comment mode, the state in which the next thing chosen gets a comment, and returns focus to the "Comment" button in the artifact panel's header. From there, Dana presses Tab until she reaches "Close" to shut the panel. Escape closes the panel only when focus is on the panel itself; on one of the header's buttons, Escape acts on that button instead.